A procurement officer at a Japanese manufacturer is drawing up a shortlist of vendors for a generative AI project on Amazon's cloud. She wants one firm that can both advise on the plan and build the system, and she is checking which credentials candidates hold.

Nomura Research Institute (NRI), a Japanese consulting and IT solutions firm, has a relevant record. According to Anthropic's case study, NRI became the first company in Japan to obtain the AWS Generative AI Competency. The case study also described NRI as the only one providing Gen AI-specific consulting and system integration services, the combination of advice and building that she is after. NRI implemented its Claude-based document review solution in Amazon Bedrock. Both claims come from Anthropic's case study, so her shortlist notes should attribute them there.